# Pre-merge checklist for OpenTelemetry changes in Anthropic Ruby SDK code

Run through these items before merging Ruby code that traces Claude API calls. A span is a single traced operation, an exporter sends spans to an output, and a span processor passes spans to the exporter.

- [ ] **Both libraries are loaded.** The file has `require "anthropic"` and `require "opentelemetry/sdk"`. Once the tracer provider is registered, `Anthropic::Client.new` with no arguments is a valid way to create the client.

- [ ] **Console printing wraps the exporter in the processor.** The processor is what gets added to the configuration, and both classes come from `OpenTelemetry::SDK::Trace::Export`.

  ```ruby
  OpenTelemetry::SDK.configure do |config|
    config.add_span_processor(
      OpenTelemetry::SDK::Trace::Export::SimpleSpanProcessor.new(
        OpenTelemetry::SDK::Trace::Export::ConsoleSpanExporter.new
      )
    )
  end
  ```

- [ ] **Client options have the right depth.** If the client is configured explicitly, `content_mode:` is nested inside `traces:`, and `tracer_provider:` stands beside `traces:` at the top of the hash.

  ```ruby
  client = Anthropic::Client.new(
    open_telemetry: {
      tracer_provider: OpenTelemetry.tracer_provider,
      traces: {content_mode: :content}
    }
  )
  ```

- [ ] **The conversation ID rides on the request.** It appears in the call's `request_options:`, wrapped in an `open_telemetry:` hash.

  ```ruby
  client.messages.create(
    model: "claude-opus-5-6",
    max_tokens: 1024,
    messages: [{role: "user", content: "Hello, Claude"}],
    request_options: {open_telemetry: {conversation_id: "conv_42"}}
  )
  ```

- [ ] **Session events keep their underscore.** The Ruby method for sending one is `client.beta.sessions.events.send_`, in the `beta` namespace, and its last character is `_`. To tie the event to the application's trace, the call goes inside a `tracer.in_span` block opened by the application's tracer.